# Decision guide: which value of `OTEL_LOG_TOOL_DETAILS` suits your cost reports?

Claude Code's cost counter, the OpenTelemetry metric `claude_code.cost.usage`, attributes each request with `agent.name`, `skill.name`, `plugin.name`, `mcp_server.name`, and `mcp_tool.name`. Any of these five can show a `"custom"` or `"third-party"` placeholder in place of a name. The environment variable `OTEL_LOG_TOOL_DETAILS` changes that.

**Set it to `1` when you need cost per named component.** The five attributes then carry real names. This matters in two common cases. User-defined subagent types otherwise appear in `agent.name` as `"custom"`. User-configured MCP servers, and their tools, can otherwise appear as `"custom"` in `mcp_server.name` and `mcp_tool.name`.

**Leave it unset when built-in and official names are enough.** Built-in agents and agents from official-marketplace plugins appear verbatim, as do official-marketplace plugin names. Built-in, claude.ai-proxied, and official-registry MCP server names also appear verbatim. Third-party names are less predictable: `plugin.name` can read `"third-party"`, but from v2.1.348 third-party plugin and skill names can appear verbatim while the variable is unset.

**Set it to `0` to hide third-party names** in both `plugin.name` and `skill.name`.

Some gaps in the data have other causes. `marketplace.name`, the marketplace that the owning plugin was installed from, is emitted only for official-marketplace plugins, even with the value `1`. `agent.name` is absent when no named subagent type issued the request. `plugin.name` is present only when a plugin provides the active skill or subagent, or when its `$.model` call made the request. The two MCP attributes are absent when the request consumed no MCP tool result.